Marcus, a budget analyst, found a set of press-release commands in Claude Desktop that he never asked for and never uses. His agency's administrator put them there for all staff. He would like them gone, but he assumes they are mandatory or will reappear.

In Claude for Government, those commands came from a plugin, a package that can add skills, slash commands and sub-agents. The administrator gave it the **Auto-install** behavior, which installs a plugin on every member's Claude Desktop with no member action.

Marcus is allowed to remove it. A member can remove a plugin that an administrator installed automatically, and it stays removed on the device where the member removed it. If Marcus removes it on his office laptop, it stays off that laptop. Administrators choosing **Auto-install** should expect that some members may have taken the plugin off their devices this way.